The code execution tool on the Claude API can accrue billed time without being called. This matters when the tool is billed by execution time, which is the case when the request includes neither `web_search_20260209` (or later) nor `web_fetch_20260209` (or later). If such a request includes files, they are preloaded onto the container. Because of that preloading, execution time is billed even if the tool is not called.